When a room lookup fails, a hotel chain's Ruby chatbot carries on as though it succeeded, because its developer was waiting for an exception. The Ruby client in the Model Context Protocol (MCP) tutorial "Build an MCP client" (docs version 2026-07-28) reads the failure from the result instead of expecting a failing tool to raise. It runs each tool Claude requests with `@mcp_client.call_tool`, where `@mcp_client` is the connected `MCP::Client`. The output comes from `result.dig("result", "content")` and the error flag from `result.dig("result", "isError")`. Content is a list of block types, so only the text ones are forwarded.

```ruby
result = @mcp_client.call_tool(name: tool_use.name, arguments: tool_use.input)
is_error = result.dig("result", "isError") == true

tool_result_content = result.dig("result", "content")
result_text = if tool_result_content.is_a?(Array)
  tool_result_content.filter_map { |content_item| content_item["text"] }.join("\n")
else
  tool_result_content.to_s
end
```

The flag goes back to Claude as `is_error`.